**Q: I build agent harnesses, and I'm curious how lean the setup was in Anthropic's circuit design work with Diode Computers. My guess is basically files, a shell and a compiler. Close?**

Very close. In the agentic setup that Anthropic described on December 12, 2025, Claude was given tools to read and write files and to execute bash commands. It also had access to the compiler for Zener, Diode Computers' language for printed circuit board schematics, along with the documentation of that language and a few examples. Anthropic states that it had nothing else. With those resources, Claude was asked to take a chip's documentation as input and produce a full reference design for the chip in Zener.